**Q: Coming from the Claude Console, I know "admin" and "developer." What are the role names in Claude Enterprise, and how do custom roles get attached to people?**

A Claude Enterprise organization, the kind for using Claude apps such as claude.ai, has its own roles. Each member has one organization role, such as primary owner, organization owner, or user.

Custom roles reach members through groups: a group connects members to custom roles. Note where groups live. They belong to the parent organization, the container that normally comes with Claude Enterprise and holds a company's linked organizations. The organization role is held within the Claude Enterprise organization, while the group sits one level up.